"A list of 63 subjects is the problem restated" is the reason bulk subject lines stay out of a business owner's email digest. Three other things are excluded as well: accounts of how the mail was sorted, item-by-item contents of the handled group (the mail filed and archived, which the owner can ask to see), and hedges about confidence attached to every entry. Where Claude was unsure about one item, it says so on that item alone. The list of omissions comes from inbox-manager, a skill in Anthropic's Small Business plugin.